A platform engineer inherits a repository that has been connected to a hosted quality service for some time. The settings produce low-value warnings, and he wants to improve them without running any analysis on his own machine.

Because the repository already exists on Codacy Cloud, the `configure-codacy-cloud` skill in the Codacy plugin for Claude Code applies. It tunes an existing Codacy Cloud repository's configuration directly on the cloud, without local analysis. The skill imports the current config, suggests higher-signal tools and patterns, and reanalyzes. Importing means the tuning begins from the settings his predecessors left, and higher-signal suggestions aim at findings more worth acting on. The condition to check first is that the repository is already on Codacy Cloud, since the skill works on existing ones. He then asks Claude Code to tune that repository's Codacy Cloud configuration.